**Steering a rewind summary in Claude Code**

How you select a **Summarize** option in Claude Code's rewind menu (`/rewind`) decides whether you can guide the result. Pressing the option's number key compresses the conversation at once, with no instructions from you. To say what the summary should concentrate on, use the arrow keys to highlight the option, enter your instructions, and confirm with `Enter`. The instructions go where the highlighted row reads **add context (optional)**.